project-artifact, Anthropic's plugin for project status pages, does its publishing through the `Artifact` tool that is built into Claude Code. The result is a page at an address of the form `claude.ai/code/artifact/...`. That page starts out private to the user who created it, and it stays private until the user shares it with teammates from the claude.ai viewer.